**Stopping Claude from editing a file as part of publishing**

Claude Code can make a small edit to an artifact's file in the same step that publishes the artifact, its interactive page on claude.ai, with no `Edit` or `Write` call. If you don't want these one-step updates, two actions are needed: set an environment variable to `0`, then quit and start Claude Code again, since a session that is already running won't pick up the new value. The variable is `CLAUDE_CODE_ARTIFACT_PUBLISH_EDITS`, and it can go in `~/.claude/settings.json`:

```json
{"env": {"CLAUDE_CODE_ARTIFACT_PUBLISH_EDITS": "0"}}
```